`../../etc/passwd`, `; rm -rf ~` and a 10GB file are the adversarial inputs a local MCP server should be tested with before release. The developer should also confirm that secrets stay out of logs and tool results, that reads, listings and searches are size-capped, and that write/delete tools are separate from read tools and annotated with `readOnlyHint` or `destructiveHint`. Processes should be spawned with `execFile` or array argv, never `exec()` or `shell=True`, and all path parameters need a containment check. Together these form the pre-shipping checklist in `local-security.md`, from the `build-mcpb` skill of Anthropic's `mcp-server-dev` plugin.